As a first cut at dividing a campaign budget, 5-10% can go to testing and experimentation such as new channels, A/B tests and pilots; 10-15% to tools and technology such as analytics, automation and CRM; 10-20% to events and sponsorships such as conferences, webinars and meetups; 20-30% to content production such as blog, video, design and ebooks; and 30-40% to paid acquisition through search ads, social ads and display. The shares are meant to shift with goals and historical data. They make up the Channel Allocation Framework in the campaign-plan skill of Anthropic's marketing plugin.